# Timeline: what restarts, and when, once an agent is active again

This timeline follows an agent on a self-hosted Claude Managed Agents server that has a workflow run, a scheduled deployment, and an old idle session.

**Before the request.** Pause or archive any scheduled deployment that you don't want, because deployments start sessions again after the unpause. Reset the idle time of a session that is past its idle limit, or it can lose `/workspace` soon afterward. If the agent must not start a turn unprompted, end each session's workflow runs and wait until they leave the list of open runs.

**The request.** This version uses a single sign-on token. With the server API key, send `x-api-key: $ANTHROPIC_API_KEY` in place of the `Authorization` header.

```bash
curl "$ANTHROPIC_BASE_URL/v1/agents/agent_local_011CYm1BLqPXpQRk5khsSXrs/unpause" \
  -sS \
  --fail-with-body \
  -X POST \
  -H "Authorization: Bearer $ANTHROPIC_AUTH_TOKEN" \
  -H "anthropic-version: 2026-10-21" \
  -H "anthropic-beta: managed-agents-2026-04-01"
```

`$ANTHROPIC_BASE_URL` must be your server. Using `https://api.anthropic.com` sends the credential to Anthropic. The response shows `status.type` as `active`.

**Immediately after.** The agent's own sessions wait for a message or for the answer to an open call. A coordinator's session, meaning one that uses this agent as a subagent, can run the agent's work at once.

**While nobody acts.** A workflow run that paused with the agent stays paused, and that time counts toward its time limit. To continue it, send its session a message asking the agent to resume it.

**If a run ends.** A run that ends after the unpause, for example at its time limit, can make the agent start a turn with no message.